An agent ID, such as `agent_01HqR2k7vXbZ9mNpL3wYcT8f`, is how a session in Claude Managed Agents (beta) points to its configuration. You create the agent a single time, and the response includes the ID. From then on, each time you start a session, you reference the agent by that ID. Agents are versioned resources and are easier to manage across many sessions.